Sorting a founder's entire workload into what can be systematized, what can be delegated and what still deserves the founder's own time is the fix for a common Launch stage problem. The symptoms are one-hour decisions that drag on for a week, a support backlog that only the founder can answer, and operational tasks that depend on the founder's memory. Anthropic describes both the symptoms and the audit under the heading "The founder becomes the bottleneck" in "The Founder's Playbook: Building an AI-Native Startup."